Changing retention settings after the fact won't delete API request and response copies that were already kept. Those copies can exist once an organization has access to the Enterprise Frontier Safeguards beta on Claude Platform, in any workspace set to retain data, whether the storage is Anthropic-managed or the organization's own bucket. Being kept doesn't make a copy readable by your team. Reading one requires either that Anthropic flags it for your review or that you connect **Safety Case and Transcript storage**.